**Q: I assume a Claude Code slash command can ask one opening question and then decide what else to ask from the reply, so simple setups skip the detail. Is that a documented pattern?**

Yes. It is "Conditional Question Flow", Pattern 3 in the interactive-commands reference of the command-development skill (plugin-dev plugin, anthropics/claude-plugins-official). The command makes one initial call to AskUserQuestion, the tool for asking the user to choose, and branches on the answer.

The example opens with "How complex is your deployment?" under the header "Complexity". "Simple" gets no additional questions and a minimal configuration. "Standard" leads to questions on load balancing strategy and scaling policy. "Complex" leads to questions on orchestration platform (Kubernetes, Docker Swarm), service mesh (Istio, Linkerd, None), monitoring (Prometheus, Datadog, CloudWatch) and logging aggregation. The command finishes by generating configuration for the selected complexity level.